**Is there a ready-made example for summarizing a recurring email from one person? My CEO sends a weekly update and I'd love a one-click digest.**

Yes. The email-agent demo in the anthropics/claude-agent-sdk-demos repository covers this case among the example templates in its Actions Specification (v2). Actions are specific operations that a user triggers with one click in the chat, and each is built from a TypeScript template that exports a `config` and a `handler`.

The template you want is "Summarize CEO Weekly Updates", with the id `summarize_ceo_weekly_updates`, in `agent/custom_scripts/actions/summarize-weekly-updates-from-ceo.ts`. It produces a concise summary of the CEO's weekly update emails, concentrating on key initiatives and decisions.

```typescript
export const config: ActionTemplate = {
  id: "summarize_ceo_weekly_updates",
  name: "Summarize CEO Weekly Updates",
  description: "Generate a concise summary of the CEO's weekly update emails focusing on key initiatives and decisions",
  icon: "📊",
  // parameterSchema follows
};
```